A design agency on a Claude Team plan has a plugin full of its own brief templates and house conventions. Marco, the studio manager, wants every colleague to have it but hesitates, because he wonders whether adding it to claude.ai would put it in a catalog that strangers can browse.

It would not. When an organization on a Team or Enterprise plan adds its own plugin through organization settings on claude.ai, that plugin stays private to the organization. Members receive it on their accounts, and chat and Cowork use it from there. A public listing is a different action, done by publishing the plugin to the directory. Marco can add the plugin in organization settings now, and the agency would go through directory publishing only if it later decided to offer the plugin to the public.